# Owner's checklist: Claude Science in Cowork with Chat and Cowork unified turned off

Use this list if you are an Owner of a Team or Enterprise organization that keeps the **Chat and Cowork unified** setting off and still wants Claude Science, the beta set of scientific research tools for Claude. Members get fewer features than with the setting on, and they can use Claude Science only in Cowork tasks on their own computers, not in cloud tasks.

**Eligibility**

- [ ] HIPAA compliance is not enabled for the organization.
- [ ] The organization doesn't use a customer-managed encryption key for only some workspaces. (A key for the whole organization brings additional steps and limits.)

**Before set-up**

- [ ] Cowork is on.
- [ ] **Local tasks** in **Organization settings > Capabilities** is on, if the setting appears.
- [ ] **Allow local MCP servers** in **Organization settings > Connectors** is on, if it appears. It also lets members run local servers they add themselves, and a device policy can override it.

**Set-up**

- [ ] Select **Set up** in **Organization settings > Claude Science**.
- [ ] If asked where members will use Claude Science, choose **In Cowork only**, then **Continue**.

**After set-up**

- [ ] **Members' computers** is on.
- [ ] Custom roles include **Local code execution**.
- [ ] Members have added **Claude Science** from **Plugins** or **Customize** in the sidebar, or an Owner has installed it for them.
- [ ] Members start Cowork tasks on their computers in the Claude desktop app, version 19.28495.1 or later.

Research sites, SSH, the Reviewer, and interactive viewers behave here just as they do for organizations with zero data retention for Claude Code, so the same instructions apply.